Step 2, named Extract, is a stage of the clinical-note-extract skill in Anthropic's anthropics/healthcare GitHub repository. The skill takes clinical notes together with a schema, which is the list of variables to pull out of each note. The goal of Step 2 is one entry for every variable in that schema. Any entry whose value is not null must be backed by a span, meaning text copied verbatim from the note that supports the value.